**Why Claude can still reach a text file, image, or archive**

A text file in OneDrive, an image on SharePoint, or an archive attached to an unblocked Outlook email stays reachable for Claude in Claude Desktop after label blocking is configured. These formats fall outside what the local Microsoft 365 connector checks against `sensitivityLabels`, its list of blocked Microsoft Purview sensitivity labels. When the email itself is blocked, however, its attachments are blocked along with it.